# Diagnosing `API returned an empty or malformed response`

`API returned an empty or malformed response` during compaction (summarizing a conversation to shorten it) in Claude Desktop on third-party (3P) is diagnosed from the LLM gateway's logs. Find the non-streaming summary request, the one with `stream` set to `false`, and check what the gateway returned for it. When the logs don't contain that request, something in front of the gateway answered it, such as a proxy, a firewall, or a sign-in page.